**Sequencing your first messages to a bucket-holding customer**

Send information before you request a region. A customer on Google Cloud Storage should already know which Cloud Storage regions are supported and which organization policies to check. One on Amazon S3 should have the list of supported AWS regions and should know how to check whether an AWS organization policy blocks Anthropic. Enterprise Frontier Safeguards (EFS) on Claude Platform puts this step before the customer picks where their bucket goes.